**Does everyone have to replace the signing key when upgrading self-hosted Claude Managed Agents?**

*Someone added it to our upgrade ticket with no explanation of whether it applies or when to do it.*

The step is conditional. It applies if you have ever rotated your deployment's encryption key because it might have leaked. In that case, replace the signing key as part of the upgrade, on either Kubernetes or Docker Compose.

Timing matters for your ticket. Do it right after the database backup has completed without errors, and before you start the new release. The sequence in the maintenance window is then: stop running work, back up the database, replace the signing key, start the new release, and check the result.